`max_width=$((COLUMNS - 4))` is a Bash line that computes a safe width for a Claude Code status line, using the terminal width that Claude Code puts in `COLUMNS`.

```bash
max_width=$((COLUMNS - 4))
```

A line at least four columns narrower than the terminal avoids being cut off with `…`, since those columns leave room for the spacing Claude Code adds on each side. In an 80-column terminal the result is 76. If the `padding` field of `statusLine` is set, also subtract twice its value from `max_width`.